Rafael, a site reliability engineer with a claude.ai Pro plan, wrote a Bash script that shows his five-hour usage at the bottom of Claude Code. At the start of a session the `5h:` label appears without a real number behind it, and he wants it hidden until there is data.

In a Claude Code status line script, the `rate_limits` object in the JSON on stdin exists only for Pro, Max, and Ultra subscribers, or behind a Claude apps gateway with spend limits, and only after the first API response. Adding `// empty` to the jq filter produces no output when `rate_limits` is absent. The variable stays empty, and a `-n` test skips the segment:

```bash
input=$(cat)
FIVE_H=$(echo "$input" | jq -r '.rate_limits.five_hour.used_percentage // empty')

LIMITS=""
[ -n "$FIVE_H" ] && LIMITS="5h: $(printf '%.0f' "$FIVE_H")%"
```

The `printf '%.0f'` call formats the percentage as a whole number.